If you're looking for the cost of Claude calls made through a Google Cloud project on the Anthropic managed service, check the Google Cloud bill; no separate invoice comes from Anthropic. The charges land there because Google Cloud Marketplace handles billing for Claude Models on Google Cloud (Anthropic managed). Trying the service out isn't exempt: requests sent while verifying the setup are charged, and so are Claude Code prompts.